**Search results as content blocks in the Claude API**

Search results is a Claude API feature for applications with a RAG (retrieval-augmented generation) pipeline. It lets the application pass the results that its pipeline retrieved to Claude as first-class content blocks. Citation support is built into these blocks, so Claude's answer can point back to the retrieved results that support its claims.